**Troubleshooting App Attest failures in an iOS or macOS app**

These entries cover apps that authenticate to the Claude API with App Attest, the method in which a device proves the app is genuine and receives a short-lived token. Apps use it through the Claude for Foundation Models Swift package, which is in beta and needs the OS 27 betas.

**Authentication doesn't work in the Simulator.** This is expected. Attestation needs a physical device with a Secure Enclave, so the Simulator and hardware missing that component can't complete it. Switch to an API key for Simulator sessions.

**It also fails on a real device.** Check three settings. The app target in Xcode needs the App Attest capability, found under **Signing & Capabilities**. Requests have to be addressed to `api.anthropic.com`. And the workspace tied to the app integration (the app's registration in the Claude Console) must not have Anthropic Human Review switched off. An integration's workspace is fixed at creation, so it can't be reassigned to a different one.

**Calls to Claude Opus 5.6 or Claude Fable 5.2 return a 400 error.** Both are Covered Models, a group of models that require 30-day data retention. When an organization has legacy zero data retention (Legacy ZDR), App Attest requests to Covered Models are rejected with a 400. A successful test with a Developer API key doesn't rule this cause out, because such keys may be able to call those models under Legacy ZDR while the app cannot. Enable 30-day retention for the app's workspace to let the requests through. That setting applies to the workspace's Developer API key requests too.